**I spun up an empty container for my vision agent. What am I supposed to put inside?**

*Total beginner here. The model is Claude Fable 5.1, and the job is reading busy diagrams plus a few video clips.*

Two things belong in it. First come the visual files themselves in raw form, meaning your images or videos, so the agent can reach them. Second, install basic image-processing libraries. PIL and OpenCV are examples of the kind of library meant, not an exclusive list. With the files and the libraries side by side, Claude Fable 5.1 can analyze a visual, crop into it and verify what it sees over several rounds, which is how it performs best on complex visual inputs.